**Background processes through our corporate launcher. Possible in Claude Code? Which file?**

Use the `processWrapper` setting. It runs Claude Code's background processes through a corporate launcher, and it applies on macOS and Linux.

The key has two valid homes. One is user settings, the file at `~/.claude/settings.json`. The other is managed settings, which are the settings your organization deploys. Project settings in `.claude/settings.json` and local settings in `.claude/settings.local.json` are outside its scope. An individual developer on a Mac or Linux machine can therefore add `processWrapper` to their own user file, while an administrator who deploys policy would deliver it through managed settings.